Anthropic's issue-triage agent, which works through bug reports, was used to measure when cache-invalidating changes cost least. The test ran long sessions on an earlier Claude model that does not run the prefix check. Sessions began at low effort, then switched to the default effort and added one tool. Cost per session was $0.95 USD with the changes mid-session, $0.92 USD on the request that triggered compaction, and $0.75 USD on the first request after compaction. Accuracy stayed within run-to-run noise.